**What can I read back from a group membership in the Anthropic Terraform provider?**

Three read-only attributes are exposed by the `anthropic_rbac_group_member` resource, and all three are Strings. `created_at` is an RFC 3339 timestamp recording when the User was added to the RBAC Group. `email` holds the email of the User. `id` holds the ID of the User, so it has the same description as the `user_id` argument that you supply. You read these values rather than set them; the arguments you write are `rbac_group_id` and `user_id`. The provider, `anthropics/anthropic`, is in public beta.